**Unattended sessions that no longer start**

Hana runs nightly dependency checks with `claude -p`, and her team also has self-hosted runners and a service built on the Agent SDK. One morning the jobs had not started. All of them used a settings file that turns on the sandbox, and someone had left a mistake in it.

Claude Code 2.1.359 (January 5, 2027) made a breaking change for three kinds of session: self-hosted, `claude -p` and Agent SDK. Some mistakes in a settings file that turns on the sandbox now stop these sessions from starting. The change covers some mistakes, not every one.

Recovery takes two steps in order. Hana first fixes the settings file, and then she restarts any runners.